**Q: My understanding is that Claude, when connected to Miro, can read the comments on a board but can't act on them. Have I got that right?**

That understanding is mistaken. The Miro connector on the claude.com marketplace lists a use case called "Act on feedback agentically", in which Claude takes action on comments as well as reading them. According to the listing, Claude can read comments, resolve them and reply in-thread, meaning within the existing comment conversation. It can also convert scattered team discussion into a clear list of action items, and that list goes right on the Miro board.